`ByteArrayInputStream` is the wrapper that lets the Anthropic Java SDK upload in-memory bytes as a file. The stream becomes the `value` of a `MultipartField<InputStream>`, the SDK's class for file inputs, alongside a filename and a content type. That field is then handed to `FileUploadParams.builder().file(...)`.

```java
FileUploadParams params = FileUploadParams.builder()
    .file(
        MultipartField.<InputStream>builder()
            .value(new ByteArrayInputStream("content".getBytes()))
            .filename("document.txt")
            .contentType("text/plain")
            .build()
    )
    .build();

FileMetadata fileMetadata = client.files().upload(params);
```